**PHP developer here. If a turn fails schema enforcement, can I add it to the Claude tool runner's messages just to keep a full record?**

Leave it out. In Claude's PHP and TypeScript SDKs, adding that turn as the last message with `pushMessages()` or `setMessagesParams()` makes the beta tool runner run the turn's tool calls.

The failure in question is the stop reason `schema_enforcement_failed`, which models later than Claude 5.5 can return in the rare case that a response doesn't match your schema. The runner ordinarily doesn't execute tool calls from such a turn, but placing the turn at the end of the messages is one of the exceptions. To try again, start a new runner whose messages don't include the failed turn.